On Linux, Anthropic Sandbox Runtime (srt) can be pointed at specific copies of bubblewrap (`bwrap`) and `socat` in place of whatever a `PATH` search would find. The choice is strict: a configured path that is not executable counts as a dependency error, and srt does not fall back to searching `PATH`. Both settings take absolute paths and exist for Linux only. They are named `bwrapPath` for bubblewrap and `socatPath` for `socat`.